Setbacks, stalls and the passing of time each trigger a different kind of self-review for a researcher. A setback calls for the Adversity Playbook (Skill 6), while being stuck calls for Problem Inversion (Skill 7). On the calendar side, the Decision Tree (Skill 5) and its milestones get a quarterly look, and the whole workflow gets an annual review that also weighs new projects. This personal reflection guidance belongs to Skill 9, the Meta-Framework of the scientific-problem-selection skill in Anthropic's bio-research plugin (knowledge-work-plugins repository).